**I've shipped with other video SDKs and usually serve the library files myself. I assume the Zoom Video SDK for Web lets me point it at my own copy of its assets?**

Yes, it does. The second parameter of `client.init()`, called `dependentAssets`, accepts a full custom path to self-hosted assets. The video-sdk skill of the partner-built Zoom plugin, in Anthropic's knowledge-work-plugins repository, lists three named values as well:

- `'Global'`, the default, loads from `https://source.zoom.us/videosdk/{version}/lib/`.
- `'CDN'` loads from `https://dmogdx0jrul3u.cloudfront.net/videosdk/{version}/lib/`.
- `'CN'` loads from `https://jssdk.zoomus.cn/videosdk/{version}/lib`.

The skill's own example uses the default:

```javascript
await client.init('en-US', 'Global', { patchJsMedia: true });
```

To self-host, pass the full path to your assets in the place of `'Global'`.